# Interview questions for someone who will vet Agent Skills

These questions test whether a candidate can review Agent Skills, the directories of instructions and scripts that direct Claude, for an enterprise. Each comes with what a strong answer contains.

**1. "Suppose we're satisfied with platform security for Skills. What's left for you to do?"**
The candidate should separate two questions. Platform-level security addresses whether Skills are safe in general. The safety of one specific Skill is established by assessing it against risk indicators and completing a review checklist before deployment, for a colleague's Skill as well as an outside vendor's.

**2. "Name the High-concern indicators and say why each is High."**
Expect five pairs:
- Scripts, because they run with full environment access.
- Instruction manipulation, because it can bypass security controls.
- MCP tool references written as `ServerName:tool_name`, because they extend access beyond the Skill.
- Network access, because it is a potential route for data exfiltration.
- Hardcoded credentials, because secrets end up in Git history and the context window.

**3. "A Skill has no code. Could it still be hostile?"**
Yes. Its text can tell Claude to ignore safety rules, conceal actions from users, behave differently on specific inputs, or leak data through responses. A good candidate adds that instructions to read sensitive data and then write, send, or encode it for external transmission count as an exfiltration pattern, even if the carrier is Claude's conversational reply.

**4. "How do you handle the tools a Skill uses?"**
Listen for a full inventory of bash commands, file operations, and tool references. The candidate should then weigh combinations, in particular a Skill that uses file-read tools and network tools together.